**Q: I know Claude keeps notes that it shares across the workspace. If I tell it things about how I work in a Claude Tag DM, do those end up in the shared notes?**

They don't. What Claude learns in a Claude Tag direct message (DM) is kept to that DM and is never added to the notes Claude shares across the workspace. Claude's memory from your DM is available only to you. The same separation has a practical consequence: a preference or correction you give Claude in a DM shapes only your DM. If you want it to help teammates, say it in a public channel, where it benefits everyone in that channel.